**Our Bedrock application inference profile ARN isn't something people can read in the Claude Desktop picker. Can I rename it without breaking requests?**

Yes, with `labelOverride`. In Claude Desktop on third-party (3P), write the model's entry in `inferenceModels` (the picker's model list) as an object, keep the real ID in `name`, and put the display name in `labelOverride`. The field is meant for IDs that the picker can't turn into a readable name, such as an Amazon Bedrock application inference profile ARN or a gateway routing alias:

```json
{
  "inferenceModels": [
    { "name": "my-gateway-alias", "labelOverride": "Engineering default" }
  ]
}
```

Requests aren't affected by the label, because Claude Desktop still sends `name` to your provider.